Rafael maintains an open-source library whose notes for Claude Code are shared with many contributors. He would like Claude to suggest updates after a session, but he doesn't want a shared file changed before he agrees.

The `/revise-claude-md` command, from the claude-md-management plugin in Anthropic's claude-plugins-official repository, ends with a step titled "Apply with Approval". Its instruction to Claude is: "Ask if the user wants to apply the changes. Only edit files they approve."

By that point Claude has been told to show each proposed addition with a one-line reason and a diff. Suppose the proposals touch both `CLAUDE.md`, the team-shared file checked into git, and `.claude.local.md`, the personal, gitignored one. If Rafael approves only `.claude.local.md`, the instruction is to edit that file and leave `CLAUDE.md` as it is.